*Should I raise `max_tokens` on the thinking probe? Sixteen seems far too small for the model to prove anything.*

Leave it. On Claude models with preserved thinking, such as Claude Opus 5.5 and later, the API checks whether each replayed `thinking` block still matches its earlier conversation, and that verdict is decided before the first output token. A longer answer adds nothing to it, which is why `drop_block_probe.py` caps `max_tokens` at 16 by default.

The cap doesn't make the run free. Each `/v1/messages` replay is billed, so estimate the spend as the number of requests times their input size at current rates. Fetch those rates instead of relying on remembered ones, and get the budget approved before the first run.